**Q: To connect an MCP server to Claude Tag by signing in, should I use my own login? And if I make a service account, I assume it needs access to Claude too?**

Use an account made for Claude, such as a service account, because Claude acts as whichever account signs in. That account needs access to the MCP server, and it doesn't need access to Claude. After you choose the server from the **Claude's connectors** tab in **Organization settings > Claude Tag**, open the **Sign in** tab, click the sign-in button, and sign in with that account. Finish the sign-in in the same browser where you started it. An admin does this once.